`@pytest.mark.e2e` is the decorator that should mark every new end-to-end test added to the Claude Agent SDK for Python. The README in the `e2e-tests/` directory sets four more guidelines. A new test should use the `api_key` fixture to ensure that an API key is available, and it should keep prompts simple to minimize costs. It should verify actual tool execution, not just mocked responses. Any special setup requirements should be documented in that same README.